**How does the final answer get made once the documents are re-ranked? I'm following the Claude Cookbook RAG guide in Python.**

In Level 3 of the Claude Cookbook's "Retrieval augmented generation" guide (published July 2, 2024), one function, `answer_query_advanced`, handles it. It calls `retrieve_advanced`, which searches the vector database and has Claude re-rank the hits. It then places the query and the re-ranked context together in one prompt, sends that prompt to Claude, and returns the reply's text through the guide's `get_text` helper.

```python
def answer_query_advanced(query: str, db: SummaryIndexedVectorDB):
    documents, context = retrieve_advanced(query, db)
    prompt = f"""..."""  # holds the query, the context and instructions
    response = client.messages.create(
        model="claude-haiku-5-5",
        max_tokens=2500,
        messages=[{"role": "user", "content": prompt}],
    )
    return get_text(response)
```

`SummaryIndexedVectorDB` is the guide's own database class for summary-indexed documents.